An allow entry in a Claude Tag Bundle lets matching requests from Claude through to a host, yet deleting it can increase Claude's access. While the entry names a host and allows only some methods or paths, Agent Proxy, Claude Tag's network layer, refuses unmatched requests to that host. After deletion, the environment, the sandbox that Claude works in, might allow those same requests. Deleting a block entry carries the same risk. This applies to the Claude Tag API, which is in beta for Claude Enterprise organizations only.